An administrator whose users can't sign in, hit TLS failures, see a wrong model picker, run into context window errors, or have trouble with Auto mode through an LLM gateway should read the on-screen message first. That exact text is the starting point for diagnosing Claude Desktop on third-party (3P), and those five areas are the categories of gateway errors. Cards about billing or limits are a separate topic, covered by spend limits on an LLM gateway.